# Reference guide: the memo that dpa-review produces

A review of a Data Processing Agreement (DPA) with the dpa-review skill, from the privacy-legal plugin in Anthropic's claude-for-legal repository, ends in a memo with a fixed layout. The skill is invoked like this:

```
/privacy-legal:dpa-review customer-dpa.pdf
```

| Part | Contents |
|---|---|
| Work-product header | Taken from `## Outputs` in `~/.claude/plugins/config/claude-for-legal/privacy-legal/CLAUDE.md`; it differs by user role |
| Opening fields | Direction (processor or controller), review date, and whether the DPA is attached to an MSA or standalone |
| Bottom line | Two sentences, followed by issue counts under 🟢🟡🟠🔴 |
| Term-by-term | One short, self-contained block per core term |
| Privacy policy consistency | A consistent mark or a list of flags |
| Recommended redlines | The proposed edits, consolidated |
| If they won't move | A next step for each issue |

Each term-by-term block follows a deviation-memo format. It sets out what the counterparty's DPA says, what the team's playbook says, the gap between them, the risk and the proposed redline language.

The closing part, "If they won't move", gives the fallback for each issue as recorded in the config CLAUDE.md. Where the config has no fallback, the memo supplies escalation routing.

Fallbacks also figure in the skill's defensive review, which applies when the user's company is the processor. Customer DPAs, the skill says, try to push operational burden onto the processor. When a customer asks for something outside the playbook, Claude is told to push back to the team's standard position from the config CLAUDE.md while staying ready to fall back to the acceptable position.